**Choosing a block for text, rows, buttons or images in a Zoom chatbot message**

Text, key/value rows, buttons, and images or links each have their own block in a Zoom Team Chat chatbot message card. According to the team-chat skill of the partner-built Zoom plugin for Claude, the needs map to these Chatbot API block names:

```text
text            -> message
key/value rows  -> fields
buttons         -> actions
images/links    -> attachments
```

Whichever ones a card uses, they are placed as items in the card's `content.body` array.